A solo advisor has a client review on Thursday. She wants to see how far the family's holdings have moved from their targets, and she is not ready to plan any trades. The portfolio-rebalance-review skill in Anthropic's Claude for Financial Advisors plugin (GitHub repository anthropics/claude-for-financial-advisors) has a template for this, `templates/drift-analysis.md`, which lays out a household "Portfolio Drift Analysis".

The header carries the preparation date, the advisor and the scope. Scope takes one of two forms. The first is "analysis only, per advisor request", which fits her case. The second is full rebalance prep, in which the draft rebalance plan, model mapping and rationale memo follow below the analysis. The advisor's name is filled in only as she gave it. If she has not given it, the bracket stays in place for her to complete.